**Q: My manager wants to know what each developer costs us in Claude Code. The legacy cost report only groups by workspace or description. What should I call instead?**

Use the cost endpoint of the Usage and Cost Analytics API, which is in beta and has more grouping and filtering dimensions than the legacy Usage and Cost API. Filter to the Claude Code product and group by actor for a per-user breakdown:

```text
products[]=claude_code&group_by[]=actor
```

If you want cost per API key, change the grouping:

```text
products[]=claude_code&group_by[]=api_key_id
```

A second option is the Claude Code Analytics API. It provides per-user estimated costs along with productivity metrics, which helps if your manager wants both in one view.